Nine tools share the prefix `ip-one___` in one trademark plugin for Claude, so that a complete tool name looks like `ip-one___trademark-search`. After the prefix, the names are `trademark-search`, `trademark-knockout-search`, `trademark-search-field-names`, `trademark-search-field-operators`, `trademark-search-register-office-codes`, `trademark-content`, `trademark-count`, `trademark-fulltext` and `trademark-goods`. This set of tools belongs to Clarivate IPOne CompuMark Trademarks, a plugin listed in the Claude marketplace on claude.com.